`--group-by`, `--claude-project-id` and `--tags` are the `ant` CLI options for project reports from the Usage and Cost Analytics API, matching the SDK parameters `group_by`, `claude_project_ids` and `tags`. The first takes the text that would follow `group_by[]=` in a URL, the second takes project IDs, and the third takes keys and values nested under `claude_project`:

```json
{"claude_project": {"cost_code": ["CC-4410"]}}
```

Both tools turn these into URL parameters, so a tag filter's keys and values can still show up in request logs. The feature is in beta under `analytics-usage-cost-2026-08-24`.